A beekeeping co-op's hive-tracking app has an agent that uses GitHub's MCP server, and the developer cannot find where the login for that server belongs when a run starts. In Claude Managed Agents, a vault is the object that holds credentials, and the GitHub MCP credential is kept in one. With the Java SDK, the vault is attached by ID through `.addVaultId(vault.id())`, on the same `SessionCreateParams` builder that mounts the repository:

```java
var session = client.beta().sessions().create(SessionCreateParams.builder()
    .agent(agent.id())
    .environmentId(environment.id())
    .asyncTools(BetaManagedAgentsSessionAsyncToolsEnabledParams.builder().build())
    .addVaultId(vault.id())
    .addResource(BetaManagedAgentsGitHubRepositoryResourceParams.builder()
        .url("https://github.com/org/repo")
        .mountPath("/workspace/repo")
        .authorizationToken("ghp_your_github_token")
        .build())
    .build());
```

Here `vault` is the object returned by `client.beta().vaults().create(...)`, and credentials are added to it with `client.beta().vaults().credentials().create(...)`. These calls all live in the SDK's beta namespace.